**Are `apc_` IDs stable enough to hardcode in config? We have both a script and human admins rotating Claude Tag secrets.**

They're stable only across your script's changes. An update through the Claude Tag API keeps a Bundle credential's ID. When a person replaces the secret in claude.ai, the credential gets a new ID, and the old ID returns `404`.

Because your admins also rotate secrets, handle that case by listing the Bundle's credentials to find the new ID. In Python:

```python
import anthropic

client = anthropic.Anthropic()

credentials = client.beta.organization.claude_tag.bundles.credentials.list(
    "capp_011CZkZjLP1cWxj5EtMmdgbq"
)

for credential in credentials:
    print(credential.id, credential.display_name)
```

The list is newest first and includes credentials that people added in claude.ai. The Claude Tag API is in beta and is limited to Claude Enterprise organizations.